# Decision Guide: Which Zoom Scope for Streaming, Recording, Archiving or SIP Access to a Webinar?

This guide follows the Webinars table, under Zoom Meeting, in `skills/oauth/references/granular-scopes.md`. That file belongs to the Zoom plugin (`partner-built/zoom-plugin`) in Anthropic's knowledge-work-plugins GitHub repository and is based on https://developers.zoom.us/docs/integrations/oauth-scopes-granular/. The table matches each webinar endpoint to its granular scopes, which are OAuth permission strings that may appear as a base form, with an `:admin` suffix, or with a `:master` suffix.

**Does the app inspect or change a live stream?** Getting live stream details is listed under `webinar:read:livestream`, and updating a live stream under `webinar:update:livestream`. Each comes in base, `:admin` and `:master` forms.

**Does it need a join token for live streaming?** That is a separate scope, `webinar:read:live_streaming_token`, also available as `webinar:read:live_streaming_token:admin`. The table has no `:master` row for it.

**Does it need a join token for local recording?** The two options given are `webinar:read:local_recording_token` and `webinar:read:local_recording_token:admin`, again without a `:master` variant.

**Does it need an archive token for local archiving?** Only the admin scope is listed. The endpoint "Get a webinar's archive token for local archiving" shows `webinar:read:local_archiving_token:admin`, with no base form and no `:master` form.

**Does it need the webinar's SIP URI and passcode?** The endpoint is called "Get a webinar SIP URI with passcode", but the scope's action is `write` and not `read`. The listed choices are `webinar:write:sip_dialing` and `webinar:write:sip_dialing:admin`, and no `:master` variant appears.